The unified Claude experience combines chat and Cowork. The message box shows whether an account has it: if the box offers a choice of **Chat** or **Cowork**, the account doesn't have the unified experience. MCP App developers need a conversation with this experience when they check whether their organization has Claude's side panel, the area next to the conversation that can show a view of the app.